**So with the offline installer, our SSH hosts can have zero outbound access, right?**

No. The offline installer for Claude Desktop on third-party (3P) removes the need to reach `downloads.claude.ai` when setting up a Linux host for an SSH remote session, because the remote server and the Claude Code engine arrive over the SSH connection. The host still has to reach your organization's inference endpoint. If you've configured an OTLP collector, the host has to reach that too. When you write firewall rules for an SSH host, allow a path to the inference endpoint, and add one to the OTLP collector if your deployment uses it.